A thinking block can fail the Claude API's preserved-thinking check (its recorded conversation no longer matches the history sent) and still go through to the model unchanged. This is possible on Claude Fable 5.1, for example, when the request has the `thinking-binding-controls-2026-08-01` beta header but no `block_binding` field under `thinking`. The header alone activates no enforcement. Provided the request ends without an error, the API records the check and names each failing block in an entry whose type is `thinking_mismatch_allowed`.